The On-Call Kit, published in the GitHub repository anthropics/oncall-kit under the Apache-2.0 license (copyright 2026 Anthropic PBC), puts Claude in a team's Slack incident channel. When an alert fires, Claude investigates and posts a first-pass diagnosis with a link behind every claim. A human decides what to do. Claude then watches the fix land and writes down what was learned, so the next incident starts smarter. The kit's README carries this notice: "Reference implementation. Not maintained and not accepting contributions."